**Which image a returned click point describes**

A developer who draws a bounding box from a Claude API response onto an uploaded file needs to know which picture the numbers were measured on. They were measured on the resized version whenever a resize happened, counting pixels from the top-left corner. That version is the processed image: the upload after any downscaling to the model's limits, which differ between Claude 4.7 and later models and the rest. Click points and UI element positions follow the same rule, so every pixel coordinate from Claude is a position in the processed image.